**I passed my formatted text to `Markdown` through `children`, like I do with `Text`. Isn't that how all Claude Code mod elements work?**

`Markdown` works differently. This element, which formats text the way Claude's replies are formatted, takes its content in a `text` prop rather than in `children`:

```javascript
Markdown({ text: 'This is **bold**.' })
```

It also needs a `key` whenever you pass `onLinkPress`. Two related elements are `Link`, which takes an `href` and an optional `label`, and `Code`, which draws a code block. All three are available everywhere a mod draws. In the Desktop app and the VS Code extension, though, a `Link` shows as plain text unless its `href` meets certain requirements, such as being an `https:` or `http://localhost` URL.